Faced with a high bill, a developer may sketch a team of models for a Claude-powered app. Measurements on representative benchmark evals point the other way: no team arrangement won any comparison once cost and score were weighed together. The winner each time was a single strong model with its effort level set correctly, which makes that the choice to start from. The app's own eval should confirm the finding, and a few documented exceptions still merit a task-shape preflight.